An administrator does not have to set a version by hand when revising a standalone skill in Claude for Government, meaning one uploaded by itself as a `.skill` file or a zip of its folder. Uploading the changed file swaps out the plugin that contains the skill, and a new version is assigned as part of that upload. The condition for this replacement is that `SKILL.md` carries the same `name` as before.